A wholesaler of kitchen supplies in Klang handles more than supplier bills. His week includes delivery orders, credit notes, the occasional customer refund and a new van to record. He wonders whether Claude can prepare such paperwork or only bills.

His company uses Taokeh, accounting software for Malaysian small businesses, and the Taokeh connector for Claude includes these draft-creating tools:

```
create_asset_draft
create_asset_disposal_draft
create_bank_account_draft
create_bank_clearing_draft
create_bill_draft
create_contact_draft
create_contra_draft
create_credit_note_draft
create_customer_refund_draft
create_debit_note_draft
create_delivery_order_draft
create_delivery_order_invoice_draft
```

Every name ends in `_draft`, which matches how the connector writes: Claude files drafts that a person approves in Taokeh, and nothing posts by itself. The wholesaler or a colleague still approves each draft there, since the connector has no tool that posts to the ledger.